**The `draft/` directory of a Stable MCP extension**

`draft/` is the directory where upcoming changes to a Stable Model Context Protocol (MCP) extension are visible before they apply. Under SEP-3392 (Extension Lifecycle, created 2026-09-25), those changes take effect only with a core protocol revision. Each Stable extension in `ext-auth`, for example, gets its own `draft/` directory. The timing rule applies to the Stable stage; Experimental and Beta extensions iterate with Extension Maintainer approval only and may make breaking changes.